**`handoffs=[...]` when migrating to the Claude Agent SDK**

`handoffs=[...]` is a primitive of the OpenAI Agents SDK, and its equivalent in the Claude Agent SDK consists of two pieces: `AgentDefinition` and the Agent tool. A Python app that is being ported replaces its handoff list with this pair. `AgentDefinition` is also where a subagent's name is set.